**When the Claude Approvals check blocks a merge**

The **Claude Approvals** check reports who still has to approve a GitHub pull request, and it blocks a merge only when two things are true. The check has to be a required check in GitHub, and the policy, the repository's file of approval rules, has to be enforced. If the check is left optional, a pull request can merge without human review. Approvals is in public beta for Team and Enterprise plans.